The sales operations lead at a medical device distributor runs the company's customer records in Salesforce and has sat through several AI demos that never turned into anything her reps could use. She wants a consultancy that knows both Salesforce and Claude. 10K Advisors, which calls itself 10K, is that kind of firm: it describes itself as a Claude and Salesforce consultancy and was founded in 2016. It appears on the Claude Marketplace service partners page with the Select tier label. In its listing, 10K says it helps companies "turn AI from promise into production, backed by a decade of enterprise delivery."